**What an Agent Harness Is, and Why It Needs Revisiting**

An agent harness is the software scaffolding around a model: the loop, the tools, the context management and the guardrails that turn raw intelligence into a working agent. Agent harness design is the practice of deciding what belongs in that scaffolding and, as models improve, what can be taken out. Both definitions come from "Agent Harness Design: 3 Patterns for Harnessing Claude's Intelligence", a Claude Platform article that Anthropic published on April 2, 2026.

The article explains why removal is part of the job by citing Anthropic co-founder Chris Olah, who says that generative AI systems like Claude are grown more than they are built. Researchers set the conditions that direct growth, but the exact structure or capabilities that emerge aren't always predictable. A harness encodes assumptions about what Claude can't do on its own. Those assumptions grow stale as Claude gets more capable, and Anthropic argues that they should be tested.

Anthropic recommends three patterns for applications that must keep pace with Claude's evolving intelligence while balancing latency and cost:

1. Use what Claude already knows.
2. Ask what you can stop doing.
3. Carefully set boundaries with the agent harness.

The first pattern advises building with tools that Claude understands well, and a benchmark result supports it. In late 2024, Claude 3.5 Sonnet reached 49% on SWE-bench Verified, which was then state of the art. It had only two tools: a bash tool, and a text editor tool for viewing, creating and editing files. Anthropic points out that bash wasn't designed for building agents, but that it is a tool Claude knows how to use and gets better at using over time.